Each reply from Claude in a public library's catalogue helper gets copied by hand into a new history entry, field by field, and the Go developer keeps wondering whether something was dropped. The copying exists because the Claude Messages API returns one type and expects another: a response is a `Message`, while the history sent in the next request holds `MessageParam` values.

The Anthropic Go SDK does this conversion in one call, `resp.ToParam()`. In a manual tool use loop, where the application itself sends requests and runs the tools, the converted assistant turn is appended to the history before any tool calls are processed:

```go
resp, err := client.Messages.New(context.Background(), anthropic.MessageNewParams{
    Model:     "claude-opus-5-6",
    MaxTokens: 16000,
    Messages:  messages,
    Tools:     tools,
})
if err != nil {
    log.Fatal(err)
}
messages = append(messages, resp.ToParam())
```

The tool results then follow that entry as a user message.